A graduate student reading the written rules of the protocol that connects servers to Claude.ai believes he has spotted a flaw in the rules themselves, independent of how Claude.ai implements them. He wonders whether the anthropics/claude-ai-mcp repository on GitHub is where to raise it. That repository's security policy (SECURITY.md) lists issues with the MCP (Model Context Protocol) specification as out of scope and points to another destination: the modelcontextprotocol/specification repository at https://github.com/modelcontextprotocol/specification. The anthropics/claude-ai-mcp repository deals with MCP integration in Claude.ai, and its README likewise says that it does not cover the MCP specification itself. The student therefore writes up the flaw and reports it to modelcontextprotocol/specification.